Knowing which release of the Anthropic Python SDK a program really runs helps when an upgrade seems to have had no effect, since the Python environment may still be on an older one. The check is made at runtime, from within the environment that calls the Claude API. Import the `anthropic` package and print its version attribute, `anthropic.__version__`:

```python
import anthropic

print(anthropic.__version__)
```